At two in the morning an incident commander opens a fresh Slack channel because checkout is down, and she has no time to brief anyone. In the claude-tag-oncall plugin, `incident-init` runs automatically, once per channel, on Claude's first turn in a new incident or alerts channel. It does not run in a channel already set up as a team's monitoring channel. The skill loads the oncall memory (the workspace's shared notes on each team's oncall), picks the owning team, and posts one short "what's broken / what I can reach" message. What follows depends on the channel. If something was asked, it hands off to `incident-investigate`, the plugin's investigation skill. If the channel was plainly opened for a live outage, as hers was, it hands off immediately and unasked. Otherwise Claude waits to be asked.